**Questions and answers on the Zoom Number Management API**

The answers below follow the Number Management endpoint inventory in the Zoom plugin, which is part of Anthropic's `anthropics/knowledge-work-plugins` GitHub repository.

**What address do requests go to?**
The base URL is `https://api.zoom.us/v2`. Each endpoint path begins with `/number_management/` and is appended to that base.

**How is phone number plan information retrieved?**
The Phone Plan tag (a tag is a group of operations) contains exactly one operation. Its operation ID is `Listphonenumberplaninformation`, and it lists phone number plan information. Joined to the base URL, the request line is:

```
GET https://api.zoom.us/v2/number_management/plan
```

**Where are SMS consent policies created?**
POST to `/number_management/sms_consent` creates one, under the operation ID `CreateSMSConsent`. A GET on that path, `ListSMSConsents`, lists the policies.

**Does deleting a consent policy use the path that contains the policy ID?**
It does not. `DeleteSMSConsents` is a DELETE on `/number_management/sms_consent`. The path with the ID, `/number_management/sms_consent/{consentId}`, has two operations: GET (`GetSMSConsent`) retrieves a single policy and PATCH (`UpdateSMSConsent`) updates it.

**Which OAuth scopes do these operations need?**
The inventory's tables give the method, endpoint, summary and operation ID, without scope names. Its notes say that scopes are defined for each operation and frequently have granular names. The exact scopes should be confirmed on the Zoom API Hub operation page before implementation.